**Buying more seats for a Claude Enterprise organization**

To raise the seat count of a Claude Enterprise plan, an Owner or Primary Owner opens Organization settings > Organization and access and finds Total seats. Clicking "Manage" there leads to "Add or change seats," where they enter how many seats they want to add. The changes and the prorated charge can be reviewed before committing. The button that finalizes the order is "Confirm & purchase."